**How do I get version 0.13.1 of the Claude Security plugin in my GitHub Actions workflows? What goes in `uses`?**

Version 0.13.1 of the Claude Security plugin for Claude Code is selected by the hash at the end of the `uses` value. Set this line exactly:

```yaml
uses: anthropics/claude-plugins-official/plugins/claude-security@0fbfda5a91f4adc311daca25acc99132f40f0b6e
```

Apply it to each `claude-security` step in your workflows, so look through all of them if you have more than one. The job itself needs a GitHub-hosted Linux runner on GitHub.com and either Anthropic API access or a third-party provider, because it can't sign in with a paid plan. Run it only in a repository where you trust everyone who can push.